The status of a Claude Managed Agents session takes one of four values: `rescheduling`, `running`, `idle` or `terminated`. They follow this lifecycle:

```
rescheduling -> running <-> idle -> terminated
```

`running` means the agent is actively doing work. The link between `running` and `idle` goes both ways: a new event moves an `idle` session to `running`, and the session returns to `idle` once the agent is done.